`workspace_uuid` is a field in a Safety Case Transcript, the readable copy of one message under review in Enterprise Frontier Safeguards (beta). It identifies the workspace that sent the message by the workspace's UUID, which differs from the ID that starts with `wrkspc_`. When the message names no workspace, the value is `null`. The Transcript's `request` field adds detail about the sender: it includes the `metadata` parameter that you sent to the Messages API, and `user_id` is held inside that parameter.